**Q: I'm just getting started with the Zoom Meeting SDK on Windows. Beyond the basic video stuff, what does it offer for things like steering cameras or rearranging the gallery?**

According to the Windows Meeting SDK guide `video-advanced.md` in the partner-built Zoom plugin (part of the anthropics/knowledge-work-plugins repository), the `IMeetingVideoController` interface provides three sub-helpers for advanced video operations, which the guide calls "Level 3" helpers:

- `IMeetingCameraHelper` handles remote PTZ (Pan-Tilt-Zoom) camera control. It is cross-platform.
- `ISetVideoOrderHelper` batch-sets the order of videos in gallery view. It is Windows-only.
- `ICameraController` controls the local camera device. It is also Windows-only.

Of the three, only the remote camera helper is listed as cross-platform.